**Q: I keep hearing "build multi-purpose agent capabilities," but I can't picture it. What would one actually look like at a startup?**

Anthropic gives a concrete case in its November 2025 article "Building AI agents for startups": an agent that handles personalized outreach. That single agent can send HR screening questions to job candidates, draft customized marketing emails to potential customers, and follow up with investors. The three audiences differ, but the underlying skill is the same, which is writing messages that fit their context. The article says each use case improves how the agent writes contextually appropriate messages. It offers the example to illustrate building one foundational capability that solves several problems instead of a separate solution for each.